**The event object on `classic.PreToolUse` in Claude Code mods**

`classic.PreToolUse` is the mod name for the `PreToolUse` settings hook event in Claude Code. Its event `e` describes the tool call and nothing more: `e.tool` is the tool's name, and a built-in tool's arguments are fields, such as `e.command` for Bash. Other `classic.` events give `e` the fields their settings hooks read from stdin. In a mod you install, the built-in guard skips `classic.` hooks by default on a Team or Enterprise login or a managed machine.

```javascript
on('classic.PreToolUse', async ($, e, next) => {
  if (e.tool === 'Bash') $.ui.log(e.command)
  return next(e)
})
```